A technical writer uses Claude Code in fullscreen mode and had picked up the habit of pressing a shortcut to wipe the visible conversation before starting a new topic. One morning the same keys left the conversation in place and only refreshed the display.

Nothing was broken; the behavior had been rolled back. Claude Code 2.1.260 had made `ctrl+l` / `cmd+k` clear the transcript view in fullscreen mode. Claude Code 2.1.280 reverted that change, and the keys redraw the screen again. The clearing that the writer remembered was the behavior introduced in 2.1.260. After the update to 2.1.280, pressing `ctrl+l` or `cmd+k` in fullscreen mode repaints the display and does not clear the transcript view.